`runner.compact_before_next_turn()` is typically paired with a token threshold in the Anthropic Python SDK tool runner. Create the runner with the `compact-2026-09-04` beta, iterate over its messages, and request a compaction (replacing the history with a summary) whenever input tokens pass 100,000. The method does nothing when called while you are handling the compaction response itself, so the threshold cannot trigger two compactions in a row. In the code, `search_docs` is a `@beta_tool` function.

```py
runner = client.beta.messages.tool_runner(
    max_tokens=1024,
    model="claude-sonnet-5-6",
    betas=["compact-2026-09-04"],
    tools=[search_docs],
    messages=[{"role": "user", "content": "Find every page that mentions rate limits."}],
)
for message in runner:
    if message.usage.input_tokens > 100_000:
        runner.compact_before_next_turn()
```